Letting a Claude Managed Agents agent respond to messages during its tool calls takes a session setting and a beta header. The setting turns on the beta feature called async tools: at session creation, `async_tools` gets this value.

```json
{"type": "enabled"}
```

The list of required beta headers for the feature has exactly one entry, which is `managed-agents-2026-04-01`.